**Two published records of Claude Fable 5.1: the system prompt and the system card**

Claude Fable 5.1 (Claude API model ID `claude-fable-5-1`) is a legacy Anthropic model released on September 1, 2026. Anthropic publishes two documents about it whose names sound alike but whose contents differ.

The first is the system prompt. This is the prompt that Claude Fable 5.1 uses on claude.ai and in the Claude apps. It is published among the Claude Platform release notes at https://platform.claude.com/docs/en/release-notes/system-prompts/claude-fable-5-1. A reader who wants to see what prompt the model runs with in those products goes there.

The second is the system card, a report on the model's safety evaluations and on the decisions made about its deployment. It is hosted on Anthropic's main site, at https://www.anthropic.com/claude-fable-5-1-mythos-5-1-system-card.

The address of the system card names two models because one card serves both Claude Fable 5.1 and Claude Mythos 5.1. Claude Mythos 5.1 offers the same capabilities, specifications and pricing as Claude Fable 5.1, but it is offered only to organizations verified through Anthropic's verification programs, such as the Cyber Verification Program. The shared card reports evaluations and deployment decisions for each member of the pair, so a person studying either model opens the same document.

The two records therefore answer separate questions. "What prompt does Claude Fable 5.1 use in the Claude apps?" is answered in the release notes. "How was Claude Fable 5.1 or Claude Mythos 5.1 evaluated for safety?" is answered in the joint system card.